**YUV420 (I420) planes**

YUV420, also written I420, is the format of raw video frames in the Zoom Video SDK, and it divides each frame into three planes. As the Linux guide of the partner-built Zoom plugin in Anthropic's knowledge-work-plugins repository describes it, the Y plane stores luminance (brightness) at full resolution. The U plane and the V plane both store chrominance (color information), and each of them has 1/4 of the resolution of the Y plane.